**Who sets the fast mode price for Claude Opus 5.6 on Google Cloud, Anthropic or Google? Two colleagues gave me different answers.**

Each could be right, because two offerings have nearly the same name. Fast mode is the premium-priced option with up to 2.5x higher output tokens per second.

On Claude Models on Google Cloud (Anthropic managed), Anthropic's fast mode price for Claude Opus 5.6 applies: $8 per million input tokens and $40 per million output tokens.

On Claude Models on Google Cloud (Google managed), a partner-operated platform where the cloud provider invoices you, Google Cloud sets fast mode prices, including the one for Opus 5.6. Check which offering your project uses, and if it is the Google managed one, read the rate from Google Cloud's pricing page.